**anthropics/claude-ai-mcp and non-MCP issues**

The anthropics/claude-ai-mcp repository on GitHub is the communication hub for Model Context Protocol (MCP) integration in Claude.ai, and general Claude.ai issues are not part of what it covers. When an issue with Claude.ai is unrelated to MCP, the repository's README directs the user to support.anthropic.com instead.